Two colleagues at a property firm each need made-up inputs for a prompt. Ines has three sample tenant inquiries for her reply-drafting prompt. Bram's inspection-summary prompt is brand new, and he has nothing to show. They wonder whether one tool covers both.

The Claude Cookbook notebook "Generate synthetic test data for your prompt template" (August 16, 2024) does, with two data-generation prompt templates. One assumes the user has already provided example values for the variables, the double-curly-brace placeholders in a prompt. The other does not assume any examples.

Both are defined inside one Python function, `format_prompt_template_for_synth_evals(prompt_template, examples=None)`, whose `examples` argument is optional. Ines's case matches the template with examples, which places her samples in `<examples>` tags and asks for a new case from the same distribution. Bram's case matches the template without examples. The notebook uses the Claude API with `claude-sonnet-5-5`.